**Q: Once the sweep finishes, which numbers tell me what model setup is really the best deal?**

Usually `cost_per_success` and `seconds_per_success`, says the eval-audit-and-sweep guide from the "Picking the Right Model" workshop, because they fold quality and efficiency into one figure. It aggregates five metrics per cell, a cell being one model with one set of parameters:

```
pass_rate = passes / n_examples
cost_per_success = total_cost / passes
seconds_per_success = total_agent_generation_seconds / passes
```

Both per-success figures are infinity at zero passes. The fourth, `cost_per_task`, is the mean of `(input_tokens * price_in + output_tokens * price_out) / 1e6` at current per-model $/MTok pricing. The fifth, `p50_latency`, is the median `agent_generation_seconds` (the agent's summed per-turn generation time) per task.